# Troubleshooting the C# MCP quickstart client

These entries apply to the .NET console chatbot that connects Claude to a Model Context Protocol (MCP) server, a program that offers tools.

## It throws `NotSupportedException` at startup

The message reads: "An unsupported server script was provided. Supported scripts are .py, .js, or .csproj". The client chooses how to launch the server from a single command-line argument:

| Argument | Command that the client runs |
|---|---|
| Ends in `.py` | `python` with the file |
| Ends in `.js` | `node` with the file |
| Existing directory, or existing `.csproj` file | `dotnet run --project <script> --no-build` |

No argument, several arguments, a different extension, or a directory or `.csproj` path that doesn't exist all lead to the exception. Pass one server path after `--`:

```bash
dotnet run -- path/to/server.csproj # dotnet server
dotnet run -- path/to/server.py # python server
dotnet run -- path/to/server.js # node server
```

For the weather server from the MCP server quickstart, a command such as `dotnet run -- path/to/QuickstartWeatherServer` points at its location.

## The API key was never stored

The client reads a value named `ANTHROPIC_API_KEY`. To keep it in .NET user secrets, run these two commands in the project, in this order:

```bash
dotnet user-secrets init
dotnet user-secrets set "ANTHROPIC_API_KEY" "<your key here>"
```

## Pressing Enter only shows the prompt again

That behavior is intended. The chat loop reads each line with `Console.ReadLine()`, and an empty or whitespace-only line makes it prompt again without sending a query.

## Typing `quit` doesn't end the chat

The word that ends the loop is `exit`, compared without regard to case, so `EXIT` and `Exit` work too. Other non-blank text, including `quit`, is treated as a query for Claude.